**Q: Is the 50/50 average of model grader and code grader scores mandatory? For my project, output that parses matters more than anything else.**

It isn't mandatory. The Claude Academy course "Claude with Google Cloud's Vertex AI" presents averaging as a simple way to merge the two scores:

```python
score = (model_score + syntax_score) / 2
```

In this Python line, `model_score` comes from the model grader and reflects content quality, while `syntax_score` comes from the code grader and reflects technical correctness. The plain average gives them equal weight. You can adjust the weights based on what matters more for your specific use case, so in your project it is reasonable to give `syntax_score` the larger share.